Hana's lead agent saves notes without trouble, but the helper agent it delegates literature searches to never seems able to record anything. In another test session, even the lead agent cannot save a note.

Her setup is a coordinator in Claude Managed Agents on Amazon Bedrock (beta): the session's primary thread spawns session threads, each running an agent from a roster. A thread is offered a memory tool only when two conditions hold. The thread's own agent must have a `memory_toolset_20261030` entry in `tools` that enables the tool, and the session must have a `memory_store` resource. A writing tool, such as `memory_write` or `memory_append`, also needs a store attached `read_write`.

The lead agent's entry does not count for the helper's thread, so Hana gives the helper agent its own `{"type": "memory_toolset_20261030"}` entry. For the test session, she checks that a memory store is attached and that it is attached `read_write`.